**Q: Does the plugin-dev guidance on marketplace slash commands say anything about speed or about how to treat users' data?**

It covers both, as the last two Quality Standards in `marketplace-considerations.md`, a reference in the plugin-dev plugin's command-development skill (anthropics/claude-plugins-official). Performant means a Claude Code slash command runs at reasonable speed and is resource-efficient. Ethical means it respects privacy and user consent. The reference's notes on preparing usage analytics show the privacy side in practice, listing "No personally identifiable information", "Aggregate statistics only" and "User opt-out respected". Its pre-release checklist also includes "Performance acceptable" and "Privacy considered".